**The one step that changes for non-npm MCP servers**

Publishers whose Model Context Protocol (MCP) server is not distributed through npm do not need a separate procedure for the MCP Registry, which is in preview. They replace a single step, the ownership verification that npm packages handle with an `mcpName` property in `package.json`, with the mechanism defined for their own package type, and keep everything else. This applies to servers packaged as PyPI, NuGet, OCI or MCPB.